**`$client->messages->create()` and its named arguments in PHP**

`$client->messages->create()` sends a Messages request in the Claude PHP SDK, using a client made with `new Client()`. It is called with named arguments: `maxTokens:`, `messages:` and `model:`. Each entry in `messages:` is an array with `'role'` and `'content'` keys. A fourth argument, `outputConfig:`, adds structured outputs, which make Claude's response follow a JSON schema.

```php
$client = new Client();

$message = $client->messages->create(
    maxTokens: 1024,
    messages: [
        ['role' => 'user', 'content' => 'Is this urgent? The site is down.'],
    ],
    model: 'claude-opus-5-6',
    outputConfig: OutputConfig::with(format: JSONOutputFormat::with(schema: [
        'type' => 'object',
        'properties' => ['urgent' => ['type' => 'boolean']],
        'required' => ['urgent'],
        'additionalProperties' => false,
    ])),
);
```